**Q: On Amazon Bedrock, is the Claude Haiku 5.5 ID missing its `global.` prefix by mistake? The other three have it.**

It's correct as listed. The Amazon Bedrock IDs of the latest Claude models are:

- Claude Fable 5.2: `global.anthropic.claude-fable-5-2`
- Claude Opus 5.6: `global.anthropic.claude-opus-5-6`
- Claude Sonnet 5.6: `global.anthropic.claude-sonnet-5-6`
- Claude Haiku 5.5: `anthropic.claude-haiku-5-5`

Each listed value is the model's ID on Bedrock's bedrock-mantle endpoint, except that a model served only on the bedrock-runtime endpoint shows its inference profile ID instead. Copy each ID exactly, because one prefix doesn't fit all four.

For Claude Sonnet 4.5 and later, Bedrock offers global endpoints with dynamic routing and regional endpoints with guaranteed data routing. Bedrock also sets its own lifecycle dates for these models.